Before approving an incident-management plugin for his team's IDE setup, Oskar, a developer-tools administrator, wants to know which parts of it run at set moments rather than when someone asks for them.

The marketplace listing for the Rootly plugin for Claude names two such components among what is included, each with a one-line description of its timing. `PreToolUse` runs before a tool call. `SessionStart` runs when a session starts. These are listed alongside the plugin's other pieces, such as `alert` for triaging a Rootly alert and `deploy-guardian` for deployment safety. For his review, Oskar can record that the Rootly plugin has one component tied to the start of a session and another tied to the moment just before a tool call.